Marta operates a self-hosted Claude Managed Agents deployment for a furniture wholesaler, where agents look up stock through an MCP tool server. She wants proof that an agent asking for an extra permission is turned away, and she needs to know which extra permission to ask for and what refusal to expect.

Her authorization server is a Keycloak realm that accepts the deployment's workload authorization grants, the signed grants the deployment presents for its agents. The operator's scope test covers this. Against Keycloak, the scope to add is `roles`, and the attempt must get `invalid_scope`.

During setup, the administrator removes every client scope except `basic` from the deployment's client, including `roles` and `web-origins`, which sit on the second page of the list. The MCP server's own scopes are added afterward as optional. If Marta gets anything other than `invalid_scope`, fix that check and repeat every test.